**Zero to first Claude reply in Ruby, step by step?**

*I've got Ruby installed and an API key exported as `ANTHROPIC_API_KEY`. I was about to hand-write HTTP calls, but surely there's a shorter path.*

There is: the `anthropic` gem, which is the Ruby SDK for the Claude API. Install it:

```bash
gem install anthropic
```

Then require it, build a client and call `client.messages.create`:

```ruby
require "anthropic"

client = Anthropic::Client.new

message = client.messages.create(
  model: :"claude-opus-5-6",
  max_tokens: 16000,
  messages: [
    { role: "user", content: "Name three moons of Jupiter." }
  ]
)

message.content.each do |block|
  puts block.text if block.type == :text
end
```

The call passes three arguments: `model:`, written here as a Symbol; `max_tokens:`; and `messages:`, an array of hashes with `role:` and `content:`. The client picks up your key from the environment, so the constructor needs no arguments.